Starting Claude Code again is the remedy when a flag-gated feature, meaning one enabled by feature flags fetched from Anthropic, is missing right after an install or upgrade. End the session and launch `claude` again on the same machine. This works provided the first session fetched the feature flags, because Claude Code saves them locally when it does. It does not help where fetching is skipped, or where each run begins in a clean environment, such as a CI container, without the saved flags.